`scripts/run` is the script in the anthropics/anthropic-cli repository that builds `ant`, the Claude Platform CLI, from source and runs it. The repository's `CONTRIBUTING.md` presents it as the way to run the CLI locally and gives this example, which asks for help on the `messages create` command:

```sh
$ ./scripts/run messages create --help
```